"I know a good site report when I see one, but I can't put my standards into words," says a construction project manager who is handing the job to Claude Fable 5 in Claude Cowork, Anthropic's agentic AI system for knowledge work. He may not have to. According to Anthropic's July 16, 2026 guidance, when a question or decision point comes up mid-task, Claude Fable 5 looks for the answer in the context the user shared, meaning the prompt, files, folders and connected tools. It also uses that context to check its own work as it goes.

Anthropic therefore advises giving it something concrete to judge against. The manager can share an early draft of a past report along with the final version, and Claude works out his standards from what changed between the two.